A bioinformatics student has a process with one step that needs a language model, one that calls a tool and one that is plain arithmetic. He wonders what actually carries out each step when the whole thing runs, and what form the results take.

In the Vouch plugin, that worker is the vouch-stage subagent. It executes one stage of a vouch pipeline. First it reads the stage description from `pipeline.md`, the file that describes the stages. Then it runs whatever the stage requires, whether that is an LLM call, a tool invocation or a computation, and it writes the result as JSON.

All three of his steps are therefore the kind of work vouch-stage handles. vouch-run is what spawns vouch-stage for the work as it moves through the stages sequentially.